An engineering manager has been told his AI feature can go ahead "with conditions." He needs to know what the conditions are, who handles each one and whose signature ends the process.

For a CONDITIONAL result, the use-case-triage skill in the ai-governance-legal plugin (anthropics/claude-for-legal) has Claude output a table of what is required before proceeding:

```
| Requirement | Owner | Done? |
|---|---|---|
| [e.g., AI impact assessment] | [AI governance counsel] | ☐ |
```

Two more fields follow the table. The governance tier is Standard, Elevated or High, set according to the team's practice profile at `~/.claude/plugins/config/claude-for-legal/ai-governance-legal/CLAUDE.md`. The approval path names who needs to sign off for that tier. The skill's stated purpose is that a conditional answer should make the conditions concrete and the next step obvious.